**I'm a grad student and keep hearing that Claude can "talk to PubMed." What does that actually mean?**

It refers to the PubMed connector, also called the PubMed integration. It is a remote connector that links Claude directly to PubMed, the database maintained by the U.S. National Library of Medicine, which holds over 36 million citations for biomedical literature. Once it is connected, Claude can read abstracts and full papers (full text only for articles in PubMed Central) while helping you. For a thesis project, that lets Claude clarify how an experiment was approached, pull out key findings, judge whether work is novel or applicable to yours, and point you to specific papers that deserve a closer read.